**Never seen `stop_reason` `pause_turn` before. How do I resume?**

*I'm new to server tools on the Claude API. The response has a `server_tool_use` block and no result for it.*

A `server_tool_use` or `mcp_tool_use` block without a result block means the server tool is still waiting to run. To continue, put the paused response into your history as an `assistant` message and make it the last message of the next request. Don't add a user message after it.

An added user message keeps the waiting tool from running, and the request fails with `was found without a corresponding ... block`. If that has happened, remove the user message and resend. The follow-up must also still define the tool, so keep the same `tools` array, plus the same `mcp_servers` for an MCP tool.